An `agent.message` event carries the agent's text output on a Claude Managed Agents (beta) session stream. Its `event.content` holds blocks, and Python SDK code loops over them and takes `block.text` from each block whose `type` is `"text"`. Tool calls come through a separate type, `agent.tool_use`, where `event.name` gives the tool's name, such as `write` or `bash`. In the code, `stream` comes from `client.beta.sessions.events.stream(session.id)`.

```python
for event in stream:
    match event.type:
        case "agent.message":
            for block in event.content:
                if block.type == "text":
                    print(block.text, end="")
        case "agent.tool_use":
            print(f"\n[Using tool: {event.name}]")
        case "session.status_idle":
            break
```